From inside a Rust build tool for a video game studio, a developer shells out to `curl` for one single request. Everything else goes through the Anthropic Rust SDK (beta), but the SDK has no method for this Claude API endpoint.

The SDK's client can make that call itself. It has HTTP methods such as `get()` and `post()`, which take the endpoint's path, and they exist for endpoints that lack a dedicated method. A JSON request body is attached with `json_body()`. In this example, `/v1/widgets` stands in for the path being called:

```rust
let body = json!({ "name": "my-widget" });
let widget: Value = client.post("/v1/widgets").json_body(&body).await?;
```

The result arrives as a `Value`, a general JSON value, and the subprocess can be deleted from the build tool.